Pasting documents by hand is what happens when Box is not connected to the employment-legal plugin; the plugin keeps working, it just cannot pull files automatically. To switch on automatic pulls, a Claude Cowork user goes to Settings → Connectors → Add → Box → sign in, while a Claude Code user adds the Box MCP to their config or uses `/mcp`. These steps appear as example phrasing in the plugin's cold-start-interview skill, the setup routine published in Anthropic's claude-for-legal GitHub repository.